**Can I clean up nonstandard keywords in my strict tool schemas halfway through a live Claude Opus 5.6 conversation?**

Do it in new conversations if you can. The cleanup itself is needed: with structured outputs or strict tool use, Claude Opus 5.6 returns a 400 error for most keywords that aren't part of JSON Schema. Delete them, and swap `nullable` for an `anyOf` holding the original schema plus a null type:

```json
{ "anyOf": [{ "type": "integer" }, { "type": "null" }] }
```

Timing matters because Claude Opus 5.6 conversations need to be append-only. When you send a thinking block back, a prefix check verifies that the `system` prompt, `tools` and messages before it are unchanged. A modified tool schema counts as an edit, and a failed check returns a 400 error by default.